Rogo's early work, according to Head of Product Strib Walker, was proving that frontier models could do serious finance work at all. As the underlying models matured, the finance AI company's focus "moved up the stack" to orchestrating multiple models, building deeper firm-specific intelligence, and turning point capabilities into end-to-end agentic workflows. Walker said that trajectory led to Felix, Rogo's agent orchestrator, and to deeper integration of Claude into the platform.